A policy analyst at a trade association has to brief her board on a European rule. She needs the legislation itself, any rulings from the highest courts, and official commentary, and she wants to know whether one tool holds all three kinds of material.

Legal Data Hunter's listing in the Claude marketplace names three categories that its database covers: EU consolidated law, supreme and constitutional court case law, and official doctrine. These line up with her needs, with consolidated law for the text, case law for the rulings and doctrine for the official commentary. She should read the case law category closely, because the courts it names are supreme and constitutional ones. The description of coverage is the company's own, and Legal Data Hunter says the material is ingested directly from official registries such as EUR-Lex.